**Q: I made a few commits straight on my repo's default branch and figured `/ship` would push them up for review. It wouldn't. Is there a trick?**

Claude Code's `/ship` never pushes the default branch, and it says so with `you're on the default branch, which /ship never pushes`. The command needs a branch that it can commit to and push, so move your commits to a new one. One way is to run this in your shell, with your own branch name in place of `<branch>`:

```bash
git switch -c <branch>
```

With the new branch checked out, run `/ship` again in Claude Code with the same arguments.